A Bundle object in the Claude Tag API (beta, Claude Enterprise organizations only) describes a named set of access for Claude in Slack. Its fields are `type`, whose value is `"bundle"`, then `id`, `display_name`, `description`, `instructions`, `created_at` and `updated_at`. An example follows:

```json
{
  "type": "bundle",
  "id": "capp_011CZkZjLP1cWxj5EtMmdgbq",
  "display_name": "Support tools",
  "description": "Issue tracker and the support runbooks repository.",
  "instructions": "Check the support runbooks before you answer a customer question.",
  "created_at": "2026-09-12T08:15:30Z",
  "updated_at": "2026-09-30T13:02:47Z"
}
```